More complex matters, clients who expect faster turnaround, and hiring that has become harder than it used to be: Anthropic cites these three conditions as the ways in which legal work is growing more demanding. In Anthropic's view, they help put the legal profession at "an inflection point." That description appears at the start of the company's guide titled "Claude for the legal industry."